# Worked Example: From a Weather Need to a Tool Result

This example follows one need through the client-side tool search pattern in the Claude Cookbook recipe "Tool search with embeddings" (November 24, 2025), written in Python for `claude-sonnet-5-5`.

**Discovery.** Suppose a task calls for weather data and no weather tool is at hand. The pattern has `claude-sonnet-5-5` call `tool_search`, a meta-tool for finding other tools on demand. Matching tools arrive in the result and are usable right away.

**Ranking.** The application's `search_tools` function scores tools by meaning, so no exact name is needed. For "I need to check the weather" with `top_k=3`, the recipe's test gave:

| Tool | Similarity |
|---|---|
| `get_weather` | 0.560 |
| `get_forecast` | 0.508 |
| `get_air_quality` | 0.401 |

**Reply.** The function `handle_tool_search(query, top_k=5)` converts ranked results into `tool_reference` content blocks, which name tools in place of full definitions:

```python
results = search_tools(query, top_k=top_k)
tool_references = [
    {"type": "tool_reference", "tool_name": result["tool"]["name"]} for result in results
]
```

Applied to the ranking above, the first block would be `{"type": "tool_reference", "tool_name": "get_weather"}`.

**Execution.** Tool calls go to `mock_tool_execution(tool_name, tool_input)`, which picks a branch by tool name and returns a JSON string. The `get_timezone` branch is the shortest weather-group example:

```python
elif tool_name == "get_timezone":
    location = tool_input.get("location", "Unknown")
    return json.dumps(
        {
            "location": location,
            "timezone": "UTC+9",
            "current_time": datetime.now().strftime("%Y-%m-%d %H:%M:%S"),
            "utc_offset": "+09:00",
        }
    )
```

That data is fake and serves the demonstration only. A real application would call actual APIs or services at this step.